**Q: Which Xero fields does month-end-prep care about, and do draft bills count toward the close?**

Drafts are excluded from the close. In the Xero reference for the month-end-prep skill in Anthropic's Small Business plugin, a document's `status` takes one of four values: `AUTHORISED` (approved, unpaid), `PAID`, `DRAFT` or `VOIDED`. Other key fields include:

- `contact.name`: the supplier or customer.
- `total`: the document total, compared to the bank line amount when matching.
- `account_code`: the general ledger (GL) account on each line item.
- `line_item_cardinality`: the number of lines on the document, where above 1 means a split.
- `has_attachments`: present only when `include_line_items=true` is passed.
- `is_reconciled`: on a bank line, whether it has been matched to a document.